**My users' conversations vanished after a redeploy**

*New to this. I self-host a Claude Agent SDK agent, the container restarted, and now nobody can pick up their old chats. What did I miss?*

Session transcripts are written to the container's local disk by default, and that disk is lost on a restart, a scale-down, or a move to a different node. For any session a user expects to resume, attach a `SessionStore` adapter, which mirrors the transcript to durable storage. In Python, given your adapter `session_store` and a saved `session_id`, resuming uses these options:

```python
options = ClaudeAgentOptions(
    resume=session_id,
    session_store=session_store,
)
```

Anthropic offers example adapters for an object store, a key-value store, and a database. If you write your own adapter, a conformance suite is available for testing it.